**Q: I'd love to have Claude Code walk me through installing the self-hosted Agent Proxy. Can I just paste in the key and let it run everything?**

Use it for guidance, but keep the secrets out of the session. The Claude Code CLI can read the Agent Proxy setup pages and help you through the steps for the proxy, which is in public beta. The Agent Proxy key and any passwords are yours to enter, in your own terminal, meaning you type the command yourself outside any Claude Code session.

Review each change before it runs, too. Your permission mode decides which commands Claude Code runs without asking you, so check which mode you're in before you start.